At the end of a quarter, an operations coordinator at a freight company wants to clear out dozens of finished agent runs. Some produced charts she may need later, and she worries about losing the agent setups and the spreadsheets she uploaded.

Claude Managed Agents gives her two options for a session. Archiving preserves its history and blocks new events. Deleting removes the record, the events and the sandbox. Neither works on a session that is `running`.

Her setups are safe either way: memory stores, vaults, skills, environments, agents and files she uploaded all survive session deletion. The charts are different. Files that a session itself produced are scoped to it and are deleted with it, so she should download what she needs before deleting. For runs whose transcript she may reread, archiving is the better fit.